**Can I send a pull request to fix something in Anthropic's cwc-workshops repo?**

No. The GitHub repository anthropics/cwc-workshops states that it is not maintained and is not accepting contributions. It holds materials from Code with Claude workshops, which Anthropic runs, with one directory per workshop, such as `rightmodel/`, `agent-battle/` and `building-blocks/`. The repository is licensed under the Apache License 2.0, and its README carries the matching header:

```
<!-- Copyright 2026 Anthropic PBC -->
<!-- SPDX-License-Identifier: Apache-2.0 -->
```